**Q: I just got back from two weeks off and I'm buried. We have the Glean plugin in Claude. Is there anything in it that can tell me what happened while I was gone?**

Use the `catch-up` skill, which the Glean plugin for Claude includes for this situation. It catches you up on what you missed while you were away, covering meetings, decisions, action items, mentions and important threads. It works from a defined time window, which in your case would be the two weeks you were out. The skill has trigger phrases, meaning wordings that prompt it, and these include "what did I miss" and "catch me up".